**I flipped on "Enable Claude Tag in this channel" and now the channel seems to have its own setting. How do I get it to follow the workspace again?**

Click **Use inherited setting**, which sits under the switch at the top of the channel page's **General** tab. Turning on **Enable Claude Tag in this channel** does more than activate Claude in that Slack channel: it also routes the channel to **New**, the **Claude Tag version** in which bundles, skills, and custom instructions apply. **Enable Claude Tag in this workspace** does the same for a workspace, and **Use inherited setting** restores inheritance there as well. You have these switches on the Enterprise plan, and on the Team plan when the Slack configuration can't be expressed as one on-or-off choice.